Two Claude Desktop releases arrived a day apart, and Tomasz, who keeps a spreadsheet of what his university lab's remote machines must have installed, wanted to know which rows to change.

The Claude Desktop release notes give the values for administrators of SSH hosts:

| | v6.28899.2 (2026-11-19) | v6.28899.6 (2026-11-20) |
|---|---|---|
| Bundled Claude Code | 2.1.328 | 2.1.330 |
| SSH helper version | e7672c0ae0f00f48e6a334d0647132f6490a5f6c | e7672c0ae0f00f48e6a334d0647132f6490a5f6c |
| Launcher contracts | 1 (sessions), 2 (plugin commands) | 1 (sessions), 2 (plugin commands) |

The SSH helper version and the SSH host launcher contracts were identical in both releases, so those rows of Tomasz's spreadsheet stayed as they were. The bundled Claude Code version was the value that differed: v6.28899.2 shipped with 2.1.328, and v6.28899.6 moved to 2.1.330.